**Q: Can I rely on Claude's Personal Finance numbers, and will it tell me what to invest in?**

On investing, no. Anthropic says that Personal Finance in Claude helps you understand your money and isn't designed to give investment advice. It has read-only access to the accounts you connect and can't invest anything for you.

On the numbers, Anthropic states plainly that Claude can make mistakes in its answers, and it recommends two checks. First, ask Claude which transactions are behind a number. If it gives you a monthly total for food and drink, you can ask to see the charges that make it up. Second, check important figures with your bank, such as the amount you'll have left before payday.